Counting tokens alone does not show whether a batch of many images, or a large document, will fit in one Claude request on Amazon Bedrock (`bedrock-runtime`). The size of the request matters as well, and it might become the constraint first. Even with a Claude 4.6 or later model and its 1M-token context window, the request must stay within Bedrock's 20 MB request payload limit.